# Retrospective: the team report that lost part of its Claude Code usage

**Setup.** A Claude Console organization tracked one team's tokens with the Usage and Cost Analytics API (beta, `anthropic-beta: analytics-usage-cost-2026-08-24`). The report passed the team's known key IDs to the `api_key_ids[]` filter.

**Symptom.** Two developers used Claude Code daily. One appeared in the report and the other did not.

**Cause.** The first developer's sign-in created an API key in the Claude Code workspace, and that key's ID, reported in `api_key_id`, was on the list. The second signed in without an API key, which leaves `api_key_id` as `null`, so no listed ID matched.

**Options considered.** An empty entry brings keyless usage into the filter:

```text
api_key_ids[]=apikey_01Rj2N8SVvo6BePZj99NhmiT&api_key_ids[]=
```

That entry is broad. Requests from the Claude Console also have no key, and neither do requests made with a Workload Identity Federation token, which are attributed to the service account the token acts as.

**Fix.** The report now groups by `actor`, the identity each request is attributed to. A member who signs in to Claude Code with a Claude Console account is the actor under either sign-in method. In the Python SDK:

```python
import anthropic

client = anthropic.Anthropic()

rows = client.beta.organization.analytics.usage.list(
    starting_at="2026-09-01T00:00:00Z",
    ending_at="2026-10-01T00:00:00Z",
    group_by=["actor", "api_key_id"],
)

for row in rows:
    print(row.group.actor, row.group.api_key_id, row.usage.total_tokens)
```

**Remaining limit.** Personal keys and service account keys report their linked user or service account as actor, with the key's ID alongside. Workspace keys (legacy) have no linked identity, so those rows show the key as actor and its ID in `api_key_id`, and they name no person.